A note-taking bot that Tomás maintains for a sales team entered client calls all morning, then began failing in the afternoon even though he was still sending a credential with each attempt. The Zoom Meeting SDK for Web returned:

```json
{
  "meetingStatus": 3,
  "errorCode": 4013,
  "errorMessage": "The OBF or ZAK token is not provided or invalid. Make sure it's not expired or malformed."
}
```

According to the Meeting SDK Web error reference in the Zoom plugin (in Anthropic's knowledge-work-plugins repository), code 4013 means the OBF or ZAK token, the authorization passed at join time, is either missing or invalid. It arrives with `meetingStatus` 3. The reference lists three fixes in order: check the token's expiration, because OBF tokens expire; verify that the token's format is correct; and regenerate the token if it has expired. Since his joins worked earlier, Tomás starts with the expiration check.